Nimbus Land, according to its listing in the Claude marketplace, is an app hosting service. Its servers are in Canada, and it is priced in CAD, meaning Canadian dollars. The listing puts both points in a single sentence: "Nimbus Land is app hosting on servers in Canada, priced in CAD."